**Q: Am I required to handle MCP log and progress messages, or can my app skip them?**

Your app can skip them. Implementing logging and progress notifications in the Model Context Protocol (MCP) is entirely optional, because they are purely user experience enhancements that help people understand what is happening during long-running operations. An application can ignore them completely, show only certain types, or present them in whatever form suits it. For example, a client could display progress updates and leave log messages out.

The trade-off shows up with slow tools. Without these notifications, users typically see nothing until the operation finishes and cannot tell whether the tool is working or has stalled.